Several AWS IAM roles occasionally need to act as one Anthropic service account when calling the Claude API through Workload Identity Federation (WIF). Only that case justifies a wider match in the federation rule, such as this one:

```json
"subject_prefix": "arn:aws:iam::123456789012:role/*"
```

Otherwise the rule should stay as narrow as the workload permits, with the exact ARN of the role as the value of `subject_prefix`.